A resuming request under Resumable Messages, a Claude API beta feature, continues a stopped turn and may differ from the earlier request in several fields. New values are allowed for `thread`, `service_tier`, `stream`, `max_tokens` and `server_timeout_minutes`. The authorization tokens in `mcp_servers` may be replaced. `cache_control` is changeable as well, with a single exception: its top-level value has to stay the same on a thread continue request.